Helena by Enrich Labs is a plugin that gives Claude access to Helena, an autonomous AI marketing agent, and search engine optimization (SEO) is one of the areas it covers. The Claude marketplace listing names two SEO activities. Helena researches keywords, and it drafts or publishes content in two formats, blog posts and landing pages.